**Q: My MCP server answers `resources/list` by sending back a bare array of resources. A teammate says that's wrong. What's the envelope meant to be?**

Your teammate is correct. In the Model Context Protocol 2026-07-28 schema, a successful reply to `resources/list` is a `ListResourcesResultResponse`, a JSON-RPC object with three members:

```ts
interface ListResourcesResultResponse {
  jsonrpc: "2.0";
  id: RequestId;
  result: ListResourcesResult;
}
```

`jsonrpc` is always `"2.0"` and `id` is a `RequestId`. The payload goes in `result`, which is a `ListResourcesResult` object. Your array belongs in that object's `resources` field, next to the other required fields `resultType`, `ttlMs` and `cacheScope`, and not at the top level of the message.